**Design note: fast mode and the cost limit in a Claude latency search**

In a measured latency search on the Claude API, the cost limit per task caps what a finished setup may spend. It is applied to whole configurations, a configuration being a model, an effort level and a thinking setting, plus the subagents' model and effort where the task uses subagents. That rule shapes how fast mode, a paid lever, is handled.

Fast mode joins model, effort and thinking as a fourth axis in any of three situations. The first is a cost limit that admits it. The second is a user who asked what it buys. The third is a pairing with savings, a smaller model for example, that might keep the total per task within the limit. Since the total is what counts, fast mode can be worth testing in such a pairing even if it would be too costly alone. With no promising pairing, the options table shows "not tried: above your cost limit" and its price.

Fast mode is weighed alongside the other three settings, which are themselves swept jointly: a larger model at lower effort can win on both speed and quality over a smaller one at higher effort, or lose on both.

After a quick first pass, the survivors run the full eval. The search then carries forward the best configuration inside the cost limit, the best one costing no more than today if that differs, and all configurations tied with either.